After reading that a Claude feature had become available to organizations like hers, a curriculum designer at a training company opened the desktop app and found nothing new. She messaged the colleague who administers the company's account to ask what was missing.

Her company is a Claude Enterprise organization with Zero Data Retention (ZDR) for Claude Code, and the feature is artifacts. According to Anthropic's Claude changelog, artifacts in such an organization stay off until someone with the Owner role turns them on. The setting is in Organization settings > Artifacts, so her request has to reach an Owner. Anthropic advises checking first that artifacts fit the organization's data policies, since ZDR doesn't cover them. Once they are on, artifacts can be used in chat and Claude Cowork on desktop, though not in Claude Code itself.